Tasks and follow-ups flow out from the primary thread of a multiagent Claude Managed Agents (beta) session, while reports and questions from other agents flow in to the agent that the session runs. Direction is always relative to the thread whose stream holds the event, primary or not. An outgoing message to another thread appears as `agent.thread_message_sent`, and an incoming one appears as `agent.thread_message_received`.